Financial accounts, transactions, categories, classes, counterparties, rules, accounting, opening balances and journals each have a query tool named after them in one accounting plugin for Claude. The nine tools are:

```
financial_accounts_query
transactions_query
categories_query
classes_query
counterparties_query
rules_query
accounting_query
opening_balances_query
journals_query
```

All nine belong to Kick, the plugin in the Claude marketplace for the Kick accounting ledger.